**Q: How long do users have to respond to an MCP sign-in prompt in Bedrock Managed Agents? I figured it times out and auto-declines after a few minutes.**

No timeout exists, and nothing is answered automatically. In the Claude Managed Agents beta on Amazon Bedrock, the wait that follows an `agent.mcp_elicitation` event (an MCP server's request for a person to act, such as signing in) has no default answer and no time limit.

The limit that does apply is the session's state. You can send the `user.mcp_elicitation_response` event only while the session accepts events, and a terminated or archived session accepts none. A `user.interrupt` reaching the thread also ends the wait: the tool call finishes with an error result, and no answer is applied afterward.